**Fixing "Cannot tell whether the resource exists"**

"Cannot tell whether the resource exists" clears once the Anthropic Terraform provider has effective admin access on the Claude API.

1. Find the provider block that manages the affected service accounts, workspace service accounts or federation resources.
2. Give that block a credential with the `org:admin` OAuth scope.
3. Confirm that the credential's user or service account holds the admin organization role.
4. Run the failed `terraform plan`, `terraform apply` or `terraform destroy` again.

The resources were kept in Terraform state when the error occurred.